When a cell shows an error in Claude Sheets, the beta spreadsheet inside Claude, an editor can select it and choose "Fix with Claude," then "Keep" or "Discard" the fix. Seeing "Ask Claude to fix" there means the chat will open instead. To get a formula from plain words, type =, describe it, select "Write this formula," and keep or discard the result. Simple requests such as "=sum B2 to B5" may show a formula immediately. Both need edit access, and what Claude does draws on usage limits. Plans with Claude Sheets are Pro, Max, Ultra, Team, and Enterprise.